Scripting the cleanup with fixed names seemed sensible at a weather analytics firm, until someone remembered rotating a token last spring. The departing cluster linked Claude to forecast data.

A Helm install of a Claude Enterprise MCP tunnel can have these Kubernetes Secrets:

| Secret | Contents |
| --- | --- |
| `mcp-tunnel` | Certificate authority (CA) and server certificate, stored by setup |
| `tunnel-connect` | Connect token |
| `tunnel-setup` | Setup token |
| `tunnel-ca` | Your own CA |
| `tunnel-tls` | Your own server certificate |

A name changes when you replace a connect token or your own CA. List what exists, find `mcp-tunnel` and each Secret you created for a token, CA, or certificate, and edit the delete command to name each one:

```bash
kubectl -n mcp-tunnel get secrets
kubectl -n mcp-tunnel delete secret mcp-tunnel tunnel-connect
```

Run both against the departing install's own cluster context and name.